Sessions sent to a Claude Code self-hosted environment (public beta, Team and Enterprise) wait on a queue until a runner, the program that executes them in your network, claims them. One way to supply runners is to launch them on your own and leave them running. The other way is to have runners started as sessions enter the queue. That job belongs to an additional process hosted by you, called the autoscaling orchestrator.